# The Opening Line of a Prompt to Claude

Of all the text in a request to Claude, the first line matters most. It sets the stage for whatever comes after it, and getting that one line right can dramatically improve the results you get back. The Claude Academy course on Claude with Google Cloud's Vertex AI gives two principles for writing it: clarity and directness. Taken together, they call for simple language that leaves no ambiguity about what Claude is supposed to do.

## Clarity

Clarity is a matter of what the words communicate. A clear prompt has three traits:

- Its language is simple enough for anyone to understand.
- It says exactly what you want and does not beat around the bush.
- It leads with a straightforward statement of Claude's task.

The third trait concerns position as well as wording. The task belongs at the front of the prompt, in the line that carries the most weight.

## Directness

Directness is a matter of how the request is structured. Two rules define it:

- Phrase the request as an instruction, not as a question.
- Begin with a direct action verb, for example "Write," "Create," or "Generate."

## Telling the two apart

The principles test different things. To check clarity, ask whether the line is plainly worded and whether it states the task up front. To check directness, look at the form of the sentence: is it an instruction, and is its first word an action verb? An opening line for Claude should pass both checks.